`BetaManagedAgentsAgentToolset20260401Params::new()` returns the Rust value representing the agent toolset in Claude Managed Agents (beta). A `BetaManagedAgentsAgentToolsetDefaultConfigParams` goes into its `.default_config(...)` and carries the permission policy, here `auto`, under which a call can pause for approval. `.add_config(...)` takes one tool config and may appear several times in the chain.

```rust
let toolset = BetaManagedAgentsAgentToolset20260401Params::new()
    .default_config(
        BetaManagedAgentsAgentToolsetDefaultConfigParams::new()
            .permission_policy(BetaManagedAgentsPermissionPolicy::auto()),
    )
    .add_config(BetaManagedAgentsWebFetchToolConfigParams::new().enabled(false))
    .add_config(BetaManagedAgentsWebSearchToolConfigParams::new().enabled(false));
```